**A background session committed and pushed a branch without asking me. Why, and can I stop it?**

That is deliberate. When a Claude Code background session has made code changes in a worktree Claude entered, Claude Code instructs Claude to preserve the work before finishing, so it survives if you delete the session and its worktree. Claude commits without asking and pushes the branch when the repository has a remote. If the task calls for it, Claude also opens a draft pull request, and a `#N` label appears on the session's row in agent view.

Your git instructions take precedence. If the task, `CLAUDE.md`, or memory says you handle committing or pushing yourself, Claude leaves git to you, for example:

```bash
claude --bg "fix the failing test; I handle committing and pushing myself"
```